A data analyst exposes a slow report builder to Claude through a server her colleague wrote. The job runs for a long time, and nobody can tell whether it is working or stuck. Her colleague's stopgap is to write status lines and diagnostics into a text file that she refreshes by hand.

The Model Context Protocol (MCP) has a message type for each of these two needs. A Progress Notification gives updates on long-running operations, so it fits reporting how the report build is advancing. A Logging Message Notification carries system log messages, which suits the diagnostic lines. Both are notification messages, meaning one-way JSON messages that require no response. Her colleague should check the transport in use, because some MCP transports, such as streamable HTTP, limit which message types can flow in which directions.